Logging code that tracks token counts for Claude Messages API responses can record fetch activity from the same place. The `usage` object lists `input_tokens`, `output_tokens`, `cache_read_input_tokens` and `cache_creation_input_tokens`, and beside them sits a `server_tool_use` object. When Claude has used the web fetch tool once, that object looks like this:

```json
"server_tool_use": {"web_fetch_requests": 1}
```

The number of web fetches is therefore read from `usage.server_tool_use.web_fetch_requests`.